A robotics lab wants an agent's shell commands to run on workers that the lab operates itself. A researcher opens the Claude Console looking for a place to register them with the lab's self-hosted Claude Managed Agents server.

The Claude Console is the wrong place. For your own workers, the processes that run tools such as `bash`, you create the environment and its environment key with the admin CLI, `cma-server-admin`. It sits at the top of the release archive, so she runs it from there:

```bash
echo "$ANTHROPIC_API_KEY" | ./cma-server-admin bootstrap \
  -base-url http://127.0.0.1:8400 -name my-env -key-file -
```

`ANTHROPIC_API_KEY` holds the server API key, which is piped to the command. The address shown suits workers on the machine that runs the quickstart stack. The printed environment ID is the one her sessions use.